To force a consistent opening, a greeting-card writer always starts Claude's reply itself: it sends a final assistant message containing "Dear" and lets the model continue. It also sets a fixed token allowance for reasoning. The team now wants to move to Claude Opus 4.6.

Both habits need attention. Claude Opus 4.6 launched on February 5, 2026 as Anthropic's most intelligent model for complex agentic tasks and long-horizon work, and it came with two API changes.

First, Opus 4.6 does not support prefilling assistant messages, which is the technique of writing the start of the reply yourself. The "Dear" message has to go. Second, manual thinking, meaning `type: "enabled"` with `budget_tokens`, was deprecated for this model. Anthropic recommended adaptive thinking in its place:

```
thinking: {type: "adaptive"}
```